**`gen_ai` attributes on `claude_code.llm_request` spans**

`claude_code.llm_request` trace spans in Claude Code received new fields in version 2.1.331, released November 23, 2026:

- `gen_ai.usage.*`
- `gen_ai.response.model`
- `gen_ai.operation.name`

One member of the usage group needs care when it is read: `gen_ai.usage.input_tokens` includes prompt cache tokens, so its value is not limited to uncached input.